**Decision guide: does the Lawstronaut plugin for Claude fit the work?**

Lawstronaut is a legal data plugin in the Claude marketplace. A team considering it can check four questions against what its listing claims.

**1. Does the work match what the plugin is built for?** The stated purposes are AI-powered legal research, compliance workflows and enterprise automation. According to the listing, users can research, draft, automate compliance and build legal AI workflows. A team whose tasks fall under one of these headings is using the plugin as its listing intends.

**2. Does the origin of the records matter?** Lawstronaut's headline claim is "52+ million verified legal records, sourced directly from official authorities." The listing adds that every result is traceable back to its official source, which is relevant when someone needs to check a result against the original.

**3. Must the data be current and broad?** The listing says the legal data is continuously updated and stays up to date as the law changes. It also describes the jurisdictional coverage as comprehensive.

**4. What does it cost?** Plans start at $15 per user per month, according to the listing. That amount is a starting price and is charged per user, so the total at that rate depends on how many people use the service.

Each answer reports Lawstronaut's own description of its product on the Claude marketplace page.